**Worked example: from a financial model to a deck with Claude for Google Workspace**

Suppose an analyst has to prepare a financial model and then present it. Claude for Google Workspace, Anthropic's beta add-on for Google Docs, Sheets and Slides, is already installed on her account.

She begins in a spreadsheet. With the file open, she chooses Extensions, then Claude, then Open Claude. This is Claude for Google Sheets, the part of the add-on that handles spreadsheets. She asks it to build the financial model and to analyze the data in the sheet. Where the model needs current figures, Claude for Google Sheets can pull in live numbers from her data sources.

Next she opens her presentation and follows the same menu path: Extensions, Claude, Open Claude. Here she is using Claude for Google Slides, which builds slides from her slides layout. She requests a few slides that explain the results. When one slide needs rewording, she selects the content in question, and Claude edits what she has selected. Claude for Google Slides also flags overlapping elements, so she can have it point out places where one item on a slide sits on top of another.

Her deck already has a theme that she wants to keep. Anthropic says that the add-on preserves existing formatting: Claude builds from the deck's theme and leaves surrounding formatting intact. Had she written a cover memo in Google Docs, Claude would, by the same account, follow her heading styles there.